`sk-ant-admin01-...` marks a Console Admin API key, which an organization admin creates in the Claude Console. Such a key can read the Activity Feed of Claude's Compliance API through the scope `read:compliance_activities`. It receives that scope only if the Compliance API is already on for the organization when the key is created. Compliance API scopes on this key type are set once and never grow, so a key dating from before enablement stays without the scope. Enable the Compliance API first, then create the key.